Ingrid wants automated review and risk ratings to run on her API's pull requests for a trial month, without merges depending on what they say. Claude Approvals has the `advisory` key for this. On a rule in `.claude/approvals.yml`, it runs classifiers, such as Claude's review, without making the rule depend on their answers. She lists their names or calls:

```yaml
# under rules
  - purpose: "Two people approve. Classifiers only inform."
    paths: ["api/**"]
    verdict: { claude: comments, seats: 2 }
    advisory: [claude/code_review, repo/change_risk]
```

Advisory classifiers can still cost money. Each run of a `repo/` classifier, such as `repo/change_risk`, is billed. For `claude/code_review`, she can be billed for a review at each push, even where Code Review is off or set to review less often. Turning Code Review's own setting down therefore doesn't protect her budget while the classifier is listed here.